**Two environments are not two security zones**

A retailer wants one agent setup for a public-facing coding playground and another whose machines can reach the pricing database. The architect plans to create two environments on a single server and treat them as walled off.

Self-hosted Claude Managed Agents doesn't provide that wall. Each deployment serves one tenant at one trust level, and environments in one deployment don't keep trust levels apart.

Two facts explain why. The server API key reaches every environment. Also, every caller with a role can run sessions in every environment, with whatever network and files that environment's workers can reach. Workers are the programs that run the agent's shell and file tools.

Under the architect's plan, a playground caller with a role could start a session in the environment that reaches pricing data. The retailer needs a separate deployment for each trust level.